**inferenceModels**

`inferenceModels` is the setting that supplies the model picker in Claude Desktop on 3P, the deployment of Claude Desktop that sends inference through a third-party provider such as Amazon Bedrock or Microsoft Foundry. A policy in the Enterprise Admin Console can narrow that list for each group. Admins migrating from Claude Enterprise need to set model access again in the new configuration, because the model settings and custom roles of the Claude Enterprise organization stay in that organization.